The Compliance API Activity Feed of the platform is where Access Transparency records arrive. A platform that offers Enterprise Frontier Safeguards (EFS) checks Access Transparency in that feed, since the records aren't delivered directly to its customers. One category is absent: on Claude Platform, there is currently no Access Transparency record for safety data in a bucket. As a result, the Sealed Safety Data of the platform's customers has no such record.